An attached Git repository lets an agent in self-hosted Claude Managed Agents read your code in its sandbox and push changes. Pick it when the agent should review the code or answer questions about it, or when you want its changes on a branch that your team can review. Files that aren't in a repository call for a different method: moving data in and out of the session.